An economics major uses Claude for coursework but has never written much code, while her lab-based friend, a biology PhD student, has only heard about it from colleagues. Both wonder whether they know enough to represent Anthropic on campus.

For Claude Campus Ambassadors, Anthropic expects some level of AI fluency and Claude proficiency, but applicants do not need to be experts in all areas. Anthropic adds, "We're here to help." The economics major's regular use of Claude speaks to that expectation even without deep technical skill. The bar is more specific for her friend. In the PhD Track, Anthropic is looking for scientists who are actively using Claude in their research, and he does not yet match that description. The program is closed for Fall 2026.